"Request full Microsoft 365 files" is an entry in Anthropic's Claude changelog, filed under the product Claude and the feature Plugins. It announced a change to what Claude can retrieve through the Microsoft 365 connector. In Claude apps that can save files, Claude can now ask the connector for the full file, where before it could get only the text extracted from that file. The change is limited to apps with the ability to save files.